# Worked example: handling meeting status in the Zoom Windows Meeting SDK

Of the three ways to implement a required listener callback that the Zoom plugin's Windows Meeting SDK guide describes (an empty stub, a logging version recommended for debugging, and a full implementation for important callbacks), `onMeetingStatusChanged` illustrates the third. The plugin is partner-built and lives in `anthropics/knowledge-work-plugins`. The method belongs to `IMeetingServiceEvent` and reports changes such as joining, ending or failing.

```cpp
void MeetingServiceEventListener::onMeetingStatusChanged(MeetingStatus status, int iResult) {
    switch (status) {
        case MEETING_STATUS_IDLE:
            std::cout << "[MEETING] Status: IDLE" << std::endl;
            break;
        case MEETING_STATUS_CONNECTING:
            std::cout << "[MEETING] Status: CONNECTING" << std::endl;
            break;
        case MEETING_STATUS_INMEETING:
            std::cout << "[MEETING] Status: IN MEETING" << std::endl;
            if (onInMeetingCallback) {
                onInMeetingCallback();  // Trigger custom logic
            }
            break;
        case MEETING_STATUS_ENDED:
            std::cout << "[MEETING] Status: ENDED (Reason: " << iResult << ")" << std::endl;
            if (onMeetingEnded) {
                onMeetingEnded();  // Trigger custom logic
            }
            break;
        case MEETING_STATUS_FAILED:
            std::cout << "[MEETING] Status: FAILED (Error: " << iResult << ")" << std::endl;
            break;
        default:
            std::cout << "[MEETING] Status: UNKNOWN (" << status << ")" << std::endl;
            break;
    }
}
```

Five named statuses get their own case, and anything else reaches `default`, which prints the value as unknown. The idle and connecting cases only write a log line.

Two cases hand control to the application. Entering the meeting calls the stored `onInMeetingCallback()`, and the end of the meeting calls `onMeetingEnded()`. Each call sits behind an `if` that tests the stored callback first, so a null one is skipped.

The integer `iResult` is printed in two cases, under different labels. With `MEETING_STATUS_ENDED` it appears as the reason, and with `MEETING_STATUS_FAILED` it appears as the error. The failed case logs that number and triggers no custom callback.